The continue-scan recipe of the Claude Security plugin for Claude Code, which resumes a stopped scan, starts by looking for two things: the `args` and the Run ID of the scan's last `Workflow` call. Both must be visible whole in the current conversation, either at the call or in the notice of its stop. When they are not, the recipe has Claude say that it cannot see the scan here, that only the session that ran the scan can continue it, and that `claude --resume` reopens a closed session. Claude then stops.